**Review notes: a generated case set for a Claude API retrieval eval**

The change under review adds pipeline-generated cases to an eval for a Claude API application that looks up information and answers in a fixed format. It also hand-edits several bad cases. Each case has a gold answer, which is the expected output that the grader treats as correct.

**1. The hand edits belong in the generator.** The edited cases all came out of the same pipeline, so their defects are symptoms of something upstream. Patching or filtering the items that happened to be noticed leaves their siblings, produced by the same bug, in the set. I suggest adjusting the generator and regenerating the cases.

**2. Some gold answers depend on live facts.** Several cases ask about prices and library versions, and dates or API responses would carry the same risk. When were these answers last verified? If the answer key has gone stale, a response that is correct today will be marked wrong.

**3. Each case tests three things together.** Passing requires retrieval, reasoning and formatting all to succeed, so a failure in any one of them gives a 0. If the aim is a single headline number, this design is fine. The change description says the goal is to learn why two prompts differ, and for that purpose one capability per case would serve better.

**4. Have the cases been compared with production traffic?** Placing a handful of generated cases next to real requests would show whether the distribution is realistic. If there is an obvious gap, please name it at the top of the results so that readers know how far the scores transfer.